Users of Mei's tutoring app complain that the screen feels frozen while the assistant works on an answer. She added a fake typing animation to cover the wait, but she would rather react to what the agent is actually producing.

Her app runs on the TypeScript Agent SDK, where `query()` returns a stream of messages that she reads in a `for await` loop. Partial message events are left out of that stream by default, because the boolean option `includePartialMessages` defaults to `false`. Setting it to `true` includes them:

```typescript
import { query } from "@anthropic-ai/claude-agent-sdk";

for await (const message of query({
  prompt: "Explain how photosynthesis works",
  options: { includePartialMessages: true },
})) {
  console.log(message);
}
```

With the option on, partial message events arrive in the same loop as the other messages. Logging them first, as above, lets Mei inspect them before she wires them into her interface.